A music festival runs its ticketing in Java, its public site in PHP and its volunteer scheduler in Ruby. All three now ask Claude for short announcements, and one engineer reviewing them wants to be sure each prints only the written part of the reply.

A Claude API response holds a list of content blocks, and each Anthropic SDK has its own test for a text block.

Java loops over `message.content()`:

```java
for (var block : message.content()) {
    block.text().ifPresent(textBlock -> IO.println(textBlock.text()));
}
```

PHP loops over `$message->content` and checks the class, imported as `Anthropic\Messages\TextBlock`:

```php
foreach ($message->content as $block) {
    if ($block instanceof TextBlock) {
        echo $block->text . PHP_EOL;
    }
}
```

Ruby loops over `message.content`:

```ruby
message.content.each do |block|
  puts block.text if block.is_a?(Anthropic::Models::TextBlock)
end
```

So the reviewer looks for `ifPresent` in Java, `instanceof` in PHP and `is_a?` in Ruby.